Archiving an email with a tap on a Home Screen button is an example of a widget changing something in a connected app. With custom widgets in Claude for iOS, which are in beta for Pro, Max, and Ultra plans, Claude can run safety checks on such actions, and those checks draw on the user's usage limits. The user learns that a widget's buttons have this ability from the "Allow" sheet in the Claude app, which says "Can read and make changes."